**Decision guide: does this MCP lifecycle change need a SEP?**

SEP-2596 (a Final Process SEP, created 2026-04-17) set out which changes to a Model Context Protocol feature's status go through a SEP, the project's community-reviewed proposal. The answers below reflect the policy as accepted, and the current MCP specification governs if anything changed afterward.

| Intended change | SEP needed? |
| - | - |
| Deprecate a feature | Yes |
| Remove a Deprecated feature after its minimum window | No |
| Extend the deprecation window | Yes |
| Restore the feature to Active | Yes |
| Shorten the twelve-month floor for a security risk | Yes, recorded in the deprecation SEP, or in a short expedited-removal SEP if that one is already Final |

*Deprecating* needs a SEP because two judgments call for community review: whether to retire the feature, and which migration path to offer. When that SEP becomes Final, the project has committed to removal and fixed the earliest date.

*Removing* adds no new judgment, so a second SEP would be process for its own sake. Removal is still a deliberate act, however. Core Maintainers decide it during release preparation, and nothing disappears merely because a timer ran out. SEP-1730, the SDK Tiering System, treats tier advancement the same way, as a maintainer decision.

*Extending, restoring and shortening* share one trait: each alters the outcome that the project had committed to, and that is what a further SEP is reserved for.

The last row of the table is the Expedited removal clause. SEP-2596 identifies no security implications of its own, since it is a governance change that adds no protocol surface, transport, authentication flow or trust boundary. Its benefit to security is indirect, in that the clause gives MCP a predictable way to retire a feature later found unsafe. A shortened window must still last at least ninety days.